**Reading why an account migration was stopped or withheld**

Not every cause of a failed personal-account migration is disclosed to the organization; in the Claude Compliance API, all undisclosed causes are replaced by the single value `migration_blocked_redacted`. Other causes are stated openly. A stop by Anthropic staff is `anthropic_staff_action`, and a stop caused by an error is `migration_failed`. An attempt made while the same personal Claude account has a different migration underway yields `already_migrating`, and an attempt made after the move has taken place yields `already_member_of_target`. Each appears in `failure_reasons` on an `account_migration_failed` activity.